**Q: Does Claude compose its whole answer at once and then send it, or is it built up some other way?**

The answer is built up step by step in the generation stage, the last of the four stages Claude uses to process an Anthropic API request. By then the input has become contextualized embeddings, which are lists of numbers representing word meanings, refined by the surrounding words. These pass through an output layer that calculates a probability for each possible next word. For "What is quantum computing?", the first-word options might be 30% "Quantum", 23% "Great", 19% "Are", and so on. Claude selects a word, adds it to the sequence, and repeats the entire process for the next word.